Lars maintains a polling app for a nonprofit's board meetings. He right-clicks inside its panel in the Zoom client, finds no option to inspect the page, and asks whether there is another way to look inside the running app.

The Debugging Guide in the `zoom-apps-sdk` skill of the Zoom plugin for Claude lists remote debugging as the alternative to the right-click "Inspect Element" route. It takes three steps:

1. Start Zoom with a remote debugging flag.
2. Open `chrome://inspect` in Chrome.
3. Find the app's WebView, the embedded browser view that shows the Zoom App.

This route is not guaranteed to work for Lars either. The guide cautions that the availability of DevTools, the browser's developer inspection tools, depends on the Zoom client version and settings, and that not all surfaces support it.